**Q: How do I pull call recordings out of Zoom Phone? I see more than one endpoint.**

The Zoom Phone API reference in the partner-built Zoom plugin for Claude (`skills/rest-api/references/phone.md` in anthropics/knowledge-work-plugins) lists three retrieval operations under its Recordings tag. All are GET requests on the base URL `https://api.zoom.us/v2`:

```
GET /phone/recordings                  getPhoneRecordings
GET /phone/users/{userId}/recordings   phoneUserRecordings
GET /phone/call_logs/{id}/recordings   getPhoneRecordingsByCallIdOrCallLogId
```

The first gets call recordings, the second gets a user's recordings, and the third gets a recording by call ID. Choose by the identifier you already hold: a user ID points to `phoneUserRecordings`, and a call ID points to the `call_logs` path. Scopes are defined per operation, so check the Zoom API Hub operation page for the exact ones before implementing.